"Yes (qualified)" is a zero data retention (ZDR) eligibility marking for Claude API features. A feature with this marking can be used under a Legacy ZDR arrangement. It retains a minimal, documented set of technical data, not your prompts or Claude's outputs. Structured outputs is one example: only the JSON schema is cached, for up to 24 hours since last use.